**`mcp-tunnel` and `data`: creating them on an added host**

`mcp-tunnel` is the deployment directory for a Docker Compose host added to a Claude Enterprise MCP tunnel, and `data` sits inside it with mode `0700` and owner and group `65532`.

```bash
mkdir -p mcp-tunnel/config && cd mcp-tunnel
sudo install -d -m 0700 -o 65532 -g 65532 data
```

Use another install name if the host already runs a tunnel stack from a directory named `mcp-tunnel`. The same name replaces that stack's containers and can overwrite its files.